**Q: Total beginner here. I copied the AcmeBot prompt for Claude and there's this `{{USER_QUERY}}` thing in it. Do I send that as is?**

No, that's a placeholder. The AcmeBot role prompting example, an enterprise chatbot prompt for Claude, is a template, and the text that your end user typed fills that spot. The placeholder sits in the user turn between two XML tags:

```text
<user_query>
{{USER_QUERY}}
</user_query>
```

If an engineer asks the bot about a design document, the filled-in version would read:

```text
<user_query>
What are the main risks in this RFC?
</user_query>
```

Keep the `<user_query>` and `</user_query>` tags around the text. The rules for interaction and scenario guidelines follow below them in the same turn.